**The `v` key in Claude Code transcript mode**

`v` is a key in transcript mode, the review view of Claude Code's fullscreen rendering (a research preview of the CLI). Enter transcript mode first with `Ctrl+o`, then press `v`: Claude Code writes the conversation to a temporary file and opens that file in the editor named by `$VISUAL` or `$EDITOR`. It is one way to get the conversation out of the alternate screen buffer, where the terminal's own search can't see it.